**What data does the Claude Enterprise Analytics API provide?**

*I maintain our internal reporting stack and want Claude usage in it programmatically. What can I pull, and is all of it generally available?*

The Analytics API brings your Claude Enterprise analytics into your own tools as data. It offers two kinds:

- Activity for each member, by day.
- Usage and cost by day, product, model, or group. This part is in beta.

Access starts with your Primary Owner, the only role that can turn the Analytics API on and create the key. The Owner role can access all analytics in the account but can't do those two steps.